# Design note: billing when a bot reruns Claude Approvals

**Context.** A team wants its GitHub App to re-evaluate pull requests automatically. Claude Approvals evaluates a pull request's latest commit again when it receives the comment `@claude approvals rerun`, placed alone on the comment's first line. Classifiers, meaning Code Review and custom ones such as `repo/change_risk`, can run again during that evaluation.

**What the bot can do.** Approvals can act on `@claude approvals rerun` when it comes from a GitHub App's bot account. The comment starts an evaluation, and classifiers that run in it are billed.

**What stays with people.** A bot's comment doesn't vouch for a commit on a fork's pull request. For that, someone with write access reads the change and then posts the command followed by the latest commit's full SHA as the comment's only text.

**Cost of targeted reruns.** When maintainers use `@claude approvals rerun <classifier>`, each run is billed, and the number of runs can exceed the number of comments. If `.claude/classifiers/` folders in several subdirectories each define the named classifier, one comment can start several runs.

**Diminishing value.** Asking a custom classifier repeatedly about unchanged code stops producing fresh answers. After three answers on the same diff, it normally returns its last answer again. A pushed commit that changes the diff lets it run once more.

**Decision.** The bot posts the plain rerun command sparingly, maintainers handle vouching on forks, and nobody reruns a custom classifier past its third answer without changing the diff.